A ski resort's developer finds two roots left from a pilot project, each self-signed and made only for connecting Claude to the lift-status tools. One expired last week. The other has 75 days left, which would cover the rest of the season.

An MCP tunnel in Claude Enterprise sets two validity rules for a certificate authority (CA) that you bring. Every such CA certificate must be within its validity period, which rules out the expired root. The second rule applies only to the **Your own CA** certificate option: more than 90 days of validity must remain. With 75 days left, the other root falls short under that option too.

If the resort uses **Your own CA**, the developer needs a root that is currently valid and has over 90 days ahead of it.